**Which plugins went away when a Claude Code marketplace was removed**

A line like `Also uninstalled 2 plugins from this marketplace:`, followed by a list of plugins, tells you that removing a marketplace in Claude Code uninstalled those plugins too. It accompanies the confirmation `Successfully removed marketplace: your-marketplace` (terminals show `claude plugin` success lines without `Successfully`). To use a listed plugin again, re-add its marketplace and then install the plugin once more. Both lines come from `claude plugin marketplace remove`:

```bash
claude plugin marketplace remove your-marketplace
```